**`toolRunner` with both toolsets in TypeScript**

`client.beta.messages.toolRunner` in the Claude TypeScript SDK runs the loop for a browser toolset and a computer toolset (both beta) at once. `MyBrowser` and `MyDesktop` are driver classes you write, and you supply `backend`, `urlPolicy`, `display` and `confirm`. Iterate the runner with `for await`, read each result through `finalMessage()`, and close both instances in `finally`.

```typescript
const browser = new MyBrowser(backend, { urlPolicy });
const desktop = new MyDesktop(display, { confirm });
try {
  const runner = client.beta.messages.toolRunner({
    model: "claude-opus-5-6",
    max_tokens: 1024,
    tools: [browser, desktop],
    messages: [
      { role: "user", content: "Copy the heading on example.com into the open text editor." }
    ],
    stream: true,
    runToolsEagerly: true
  });
  for await (const stream of runner) {
    console.log(await stream.finalMessage());
  }
} finally {
  await Promise.all([browser.close(), desktop.close()]);
}
```